# Field reference: `tool_use` and `tool_result` blocks in the Claude API

A client tool is a tool that your own code executes. Two content block types carry each call to one: Claude writes a `tool_use` block, and your application writes the `tool_result` block that answers it.

## `tool_use`, written by Claude

One or more of these blocks appear in a response whose `stop_reason` is `tool_use`.

| Field | Meaning |
|---|---|
| `id` | Identifies this one block uniquely and later ties the result to the call. |
| `name` | Says which tool is being used. |
| `input` | Holds the arguments as an object that conforms to the tool's `input_schema`. |
| `toolset_name` | Appears on members of the computer use toolset (`"computer"`) or the browser use toolset (`"browser"`). |

When `toolset_name` is present, `name` holds the member tool, such as `screenshot` or `navigate`. Route such a block by reading both fields.

## `tool_result`, written by your code

| Field | Optional | Meaning |
|---|---|---|
| `type` | No | The value is `tool_result`. |
| `tool_use_id` | No | Repeats the `id` of the call being answered. |
| `content` | Yes | Carries the output as a string, or as a list of `text`, `image`, `document` or `search_result` blocks. |
| `is_error` | Yes | Is `true` when the tool failed or the call was invalid. |
| `status` | Yes | Supports async tool calls: you answer a slow custom tool's call before it finishes and deliver the output in a later `tool_result` block. |

Results for computer use and browser use members follow stricter rules: they must repeat the call's `toolset_name`, and they accept fewer content types.

The smallest result for a custom tool leaves `content` out:

```json
{
  "role": "user",
  "content": [
    { "type": "tool_result", "tool_use_id": "toolu_01A09q90qw90lq917835lq9" }
  ]
}
```